Where should you look to see what is new in Claude Code? Open CHANGELOG.md in the GitHub repository `anthropics/claude-code`. For Claude Apps, the place to go is the Claude Help Center, which holds their own release notes. If the question concerns an API update, a client SDK, or the Claude Console, the answer belongs in the Claude Platform release notes, whose entries run from newest to oldest.